A developer maintains a recipe-planning app whose requests pass through a company gateway before they reach Claude. She wants to switch to Claude Sonnet 5.6 this week and plans to change one string and deploy.

That string is indeed the first step. For every starting model, migrating Messages API code to Claude Sonnet 5.6 begins with updating the model ID:

```text
claude-sonnet-5-6
```

The same step includes a support check. She should confirm that her platform, deployment, region, SDK, and any gateway all support the new model. In her setup the gateway is the piece that is easy to forget.

The last step is also the same for everyone: test in a development environment before switching production traffic. She points a development copy of the app at `claude-sonnet-5-6`, works through the remaining migration changes there, and moves real users over only afterward.